**I assumed Anthropic could hold our OAuth client no matter how the connector is hosted. We use per-customer URLs. Any catch?**

There is a catch. Normally, to have Anthropic hold your OAuth client, you enter its client ID and secret in the Authentication step of the Claude Connectors Directory developer portal. What's available there depends on your earlier choice in the Connection step under **Users connect to different URLs**:

- With **URL pattern**, Anthropic-held client credentials can't be used.
- With **Multiple URLs**, a custom connection can't be used.

Settle your authentication approach and your URL option together. Either URL option also means the listing can be published only once it has the **Verified** label.